New users of a chat-based app often try it once and drift away, and a growth manager wonders whether switching the AI model behind that first exchange could change the outcome. Juno offers one reported result. Juno is an AI health assistant for people with chronic illness, built on a mix of Claude models. In Anthropic's customer case study, Juno reported that moving from Claude Sonnet to Claude Opus on a user's first conversation lifted conversion by 3 to 4%. The reason given was that new users reached a moment of value sooner. The figure applies to the first conversation specifically. In Juno's setup, Claude Sonnet carries the everyday check-ins, where someone describes how they are feeling, while Claude Opus takes the tool calls where accuracy matters most.